Before porting organization tooling to Claude Platform on AWS, sort its Admin API calls by what they touch. Calls that manage workspaces are supported, and so are calls for external keys, which are the encryption keys handled by actions such as `RegisterKey` and `ListKeys`. Telemetry destination calls work too, along with the usage and cost reads of the Usage and Cost Analytics API. Those four groups are the complete set of Admin API routes on Claude Platform on AWS, so a call that fits none of them is unavailable.